**Full content mode and Managed Agents turn spans**

Full content (`content` in the Anthropic SDK) is the OpenTelemetry content mode in which spans include model prompts and responses, and reading a Claude Managed Agents turn from its turn span depends on it. The default, Metadata only, leaves that content out. With Full content, `gen_ai.system_instructions` holds the system prompt on a thread's first turn span, `gen_ai.input.messages` holds the input, and `gen_ai.output.messages` holds the output. For organizations with a HIPAA or FERPA data-handling restriction with Anthropic, destinations export only metadata in either mode.